Ask two questions before relying on a Claude API per-token rate computed as reported cost over reported tokens. Is the organization on a seat-based Claude Enterprise plan? Then only usage credits appear in `GET /v1/organizations/analytics/cost` and `GET /v1/organizations/analytics/usage`, and current rates may have to come from the account's owner. Does the model's price vary with how long the prompt is? Then it has long context pricing, and the computed figure needs a comparison with Anthropic's Pricing page first. These are the two cases that restrict rates derived from the Usage and Cost Analytics API.